**Budgets in Claude Managed Agents: a textbook introduction**

Anthropic's security guidance for Claude Managed Agents (beta) asks for two decisions before an agent starts work: set a budget when each session is created, and settle in advance how the agent will be stopped. Six controls serve these goals: the session budget, the deployment budget, the `user.interrupt` event, archiving or deleting a session, pausing or archiving a deployment, and archiving or deleting a vault or credential. This passage covers the first two.

A *session budget* is a cap on spend, measured at public list prices. Its size goes in `max_list_cost.amount`, a whole number of US cents written as a string. The value `"125"` is $1.25, and `"500"` is $5. Java and PHP name the field `maxListCost.amount`, while C# and Go use `MaxListCost.Amount`.

Reaching the cap pauses the session and each of its threads. Requests already in progress can still complete, and their tool calls still run, so the final spend can land above the cap. Below the cap, the budget places no restriction on what the agent does.

A *deployment budget* is the same kind of cap, applied to each session that the deployment starts. The figure is therefore a per-session amount.

Two rules make the timing important. A session created without a budget cannot be given one later. A session that has a cap can have it changed or removed, but removal is final, because no new cap can be set on that session afterward. When a capped session needs more room, changing the amount keeps a limit in place.